**Should `claude-lock.json` go in `.gitignore`?**

*It's generated output from `ant apply`, so I figured it stays out of the repo like any build artifact.*

Commit it alongside your resource files. The lockfile that `ant apply` (`ant` CLI 1.30.0 or later) writes stores the ID of the Claude API resource each file created. The next run, whether on your own machine or in CI, uses it to locate those resources. That lookup is what makes the run update them instead of creating them a second time.

It has another use as well. When you want to start a session with an agent, look up the agent's file under `resources` and read its `id`, a value such as `agent_011CYm1BLqPXpQRk5khsSXrs`.